**Q: My Claude agent has web search plus my own inventory lookup tool. Sometimes Claude requests both at once, I get `tool_use` as the stop reason, and the search has no results block. I thought server-side searches always ran immediately?**

They don't in this case. When one group of parallel tool calls contains both web search and a client tool (one that your application executes), the Messages API holds the search back and returns `stop_reason: "tool_use"` rather than `pause_turn`.

Nothing has been lost. Run your inventory lookup, then send its output back as a `tool_result` block in the next request. The API performs the deferred search while handling that request. Your loop should accept a missing `web_search_tool_result` at this stage as normal.